Teams that use the Messages API on the Claude API, Claude Platform on AWS, or Claude Models on Google Cloud (Anthropic managed) are on platforms that support handling Safety Cases over HTTP. The status is the same whichever model is involved: beta. The feature is the Safety Cases API, the part of Anthropic's Compliance API for finding Safety Cases, reading their flagged messages and sending a response.